On a train with patchy Wi-Fi, Chloe, a front-end developer, starts Claude Code and finds the company's connected tools missing. She considers adding them by hand.

Her organization provides remote MCP servers through `managedMcpServers` in server-managed settings (Team and Enterprise plans, Claude Code v2.1.259 or later). A cached `managedMcpServers` block doesn't apply until the session's fetch confirms the payload, and Claude Code waits up to 30 seconds for that fetch before connecting MCP servers. If the fetch fails or times out, the session starts without the organization's servers.

Chloe can confirm this by running:

```
/status
```

The output says that the organization's servers are absent. She doesn't need to add anything, because the servers connect once a later fetch confirms them.